**Q: I've run my shop for years and always promoted whatever brought in the most revenue. How does the Small Business plugin treat a slow seller with a big margin?**

The content-strategy skill in Anthropic's Small Business plugin warns against ignoring it. A low-volume, high-margin service such as consulting might earn less total revenue than a cheap commodity product and still be far more profitable, and obsessing over volume winners puts busy-work ahead of profit.

Claude is told to ask which product brings in the most profit per unit and to apply each margin to its revenue. In the skill's example, service packages might be 70% margin × USD 500 = USD 350 profit, while widget bundles might be 20% margin × USD 2000 = USD 400 profit. A fourfold revenue gap shrinks to USD 50.